`cargo add serde_json` adds the crate that a Rust project needs for the Claude Managed Agents (beta) event-streaming pattern. Two functions that the developer writes, `approve` for deciding on paused tool calls and `run_custom_tool` for running custom tools, each receive a tool's name and its input. That input has the type `serde_json::Value`, which this crate defines.

```sh
cargo add serde_json
```